The `model` object of an agent in Claude Managed Agents (`Model` in C# and Go) is where the `speed` setting lives (`Speed` in C# and Go). An agent on Claude Opus 5.6 stays at standard speed once `speed` is removed from that object. This matters because `speed: "fast"`, which requests fast mode, returns an error when fast mode isn't available for the Claude Opus 5.6 request.